One agent can work one on-call page, but three pages at once need a team. The solution is an incident commander with a second agent, the investigator, on its roster: the commander starts a thread per page and compares root causes once the reports come in. Claude Code makes this change from the prompt "give it a team of investigators" in Part 2 (multiagent) of Ship Your First Managed Agent, Anthropic's workshop on Claude Managed Agents.